**Models to avoid in `autoModeClassifierModel`**

`autoModeClassifierModel` picks the model for the built-in Auto mode safety check in Claude Desktop on 3P, the check that reviews Claude's actions when the model provider doesn't. Don't set it to Claude Opus 5, Claude Sonnet 5.5, or Claude Opus 5.5. Claude Code ignores an ID that names one of these three models and chooses the model as if you hadn't set the key at all.